`session.thread_terminated` is a Claude Managed Agents webhook type that reports the end of a thread within a session. It fires when a child thread completes its work or when the thread is archived. It applies to child threads only, meaning the subagent threads of a multiagent session. The primary thread never produces this event; its end surfaces as `session.status_terminated`. Both names are values of the payload's `data.type` field.